**Q: Simple classification job, no reasoning needed. How do I switch thinking off on Claude Mythos 5?**

You couldn't at launch. When Claude Mythos 5 and Claude Fable 5 came out on June 9, 2026, adaptive thinking was always on and was the only thinking mode for both models. The setting you would reach for was not supported on either one:

```
thinking: {"type": "disabled"}
```

If a shared request builder adds that setting for lightweight tasks, leave it out for calls to `claude-mythos-5` and `claude-fable-5`. Not seeing reasoning text in a response doesn't mean thinking is off, because `thinking.display` defaulted to `"omitted"` on both models.